A roofing contractor wants Claude to draft a proposal from old job files in Dropbox, and he asks what has to be true before Claude opens them. In Anthropic's Small Business plugin, the first tenant-scope rule says that a document store (Google Drive, M365, Notion or Dropbox) is an input for the owner's own files only.

Before the first read, the plugin's skills tell Claude to confirm ownership in one of two ways. The connected account's email domain or display name can match the `## Business context` block, which holds the business name and website domain. Alternatively, the owner can have named the folder or file in the current session. The check is needed because a connector does not say whose store it is. The contractor satisfies it if his Dropbox account carries his company's domain or name, or if he names the job folder during the conversation.